Hannah runs a university research lab and suspects that someone has already written an integration for the documentation system her students use. Her web searches turn up scattered blog posts and nothing she can scan in one place.

The MCP Registry at https://registry.modelcontextprotocol.io/ is where she can browse the MCP servers that have been published to it. MCP servers expose tools, prompts, and resources that Claude can use, and remote ones are hosted on the internet. If Hannah finds a suitable remote server there, she should still verify its authenticity and connect only if it comes from a trusted source. To connect, she opens Claude's Settings, clicks "Connectors", clicks "Add", selects "Add custom connector", and enters the server URL provided by its developer or administrator. During authentication she reviews the permissions the server requests.